The rate limit use visualizations on the Claude Console Usage page (platform.claude.com/usage) help answer three questions: when the organization is hitting peak use, which specific rate limits need to be increased, and how the caching rate can be increased. The cache rate is the percentage of input tokens read from the cache. The charts show one model at a time and are visible to the Developer, Billing, and Admin roles.